**Q: I like the idea of skills in Claude Code, but I can't tell when a prompt deserves one. Also, writing the file myself sounds like a chore.**

The rule of thumb is to make a skill the second time you type a multi-step prompt you've typed before. A skill is a reusable prompt, stored as a `SKILL.md` file in `.claude/skills/<name>/`, that you run as a slash command.

As for the chore, the easiest path is to have Claude create it. Type something like:

```
make me a /standup skill that summarizes what I worked on today from git log
```

The next morning, run `/standup` instead of typing the whole request again.